**Roughly how many tokens does a couple thousand rows of CSV eat if I include it in each message? I want counts filtered by date and so on.**

A lot. In one Anthropic test, a public CSV of 1,862 rows came to about 91,000 input tokens when pasted into the prompt, and every request carried that load.

For this kind of work, keep the data out of the prompt. Upload the file through the Files API, then let Claude query it with code execution, so the answer is computed by running code over the file. That approach fits whenever the model has to compute over a table: sums, filtered counts, group-bys and date filters like yours are the question types Anthropic tested.